**Multi Round-Trip Requests in the Model Context Protocol**

Some exchanges in the Model Context Protocol (MCP) cannot finish in one step. A client starts a request, such as a tool call, and the server finds that it needs more information before it can answer. The server's follow-up is a *server-initiated request*; an elicitation request sent during a tool call is the standard example.

SEP-2322, titled "Multi Round-Trip Requests" (MRTR), addresses this pattern. It is a Standards Track proposal created on 2026-02-03, and it has reached Final status. Its central contribution is a simple way to handle a server-initiated request in the context of a client-initiated one, with two things no longer required: a storage layer shared across server instances, and statefulness in load balancing.

Two benefits motivate the design. The first is economic: without shared storage or stateful routing, the cost of operating MCP servers at scale should fall significantly in the common case. The second concerns transport. MCP's HTTP transport comes to depend less on SSE (Server-Sent Events) streams, which cause problems in many environments that cannot support long-lived connections.

Although the proposal talks mostly about tool calls and elicitation, those are stand-ins chosen for clarity. MRTR is intended as a generic mechanism for any server-initiated request within any client-initiated request. Statements about tool calls apply equally to, for example, resource or prompt requests, and statements about elicitation apply equally to, for example, sampling requests.

SEP-2322 is preserved as a historical record of the design as it was accepted. Protocol changes made after finalization do not appear in it, so implementers take their authoritative requirements from the current MCP specification and its changelog.